Kwame maintains a small HTTP wrapper that all of his team's tools use to reach the Claude API. He is adding a method that fetches the organization's federation rules and wants to know which Anthropic-specific headers the method signature should expose.

List Federation Rules (`GET /v1/organizations/federation_rules`, in the beta organization API) accepts two such headers, and both are optional. `anthropic-version` is a string; the endpoint's example request sets it to `2026-10-21`. `anthropic-beta` is an array of `AnthropicBeta` values. Kwame can therefore give his method an optional string argument for the first and an optional list argument for the second.

Authentication is separate from those two headers and is mandatory. The wrapper must send an OAuth access token with the `org:admin` scope as `Authorization: Bearer`, because Admin API keys are not accepted for this endpoint.